An `owner/*` entry on a Claude Tag Bundle, such as `acme-labs/*`, covers every repository that Claude's GitHub App reaches in that GitHub organization. Removing one covered repository means replacing the entry with the individual repositories to keep. That replacement counts as adding those repositories. Organizations with restricted changes, which include ones that store data outside the US, can't add repositories to a Bundle, so the replacement is closed to them too. Bundle repositories are managed through the Claude Tag API, in beta for Claude Enterprise organizations only.